Rate limits for Claude Managed Agents are set by type of operation and enforced per organization:

| Operation | Examples | Limit |
| --- | --- | --- |
| Create endpoints | Agents, sessions, environments | 300 requests per minute |
| Read endpoints | Retrieve, list, stream | 1,200 requests per minute |

Both limits are separate from the Messages API rate limits, which are measured for each model class in requests and tokens per minute.